A 67% share of documentation queries resolved by an AI assistant with no human stepping in, a 40% reduction in documentation bugs and outdated content, 50% faster time-to-market for new features, and a 3-4x rise in code output per engineer: these four headline figures describe one company's results with Claude. They come from Anthropic's customer case study on Mintlify, a platform for developer documentation.